Four arguments are enough for a first desktop-control request from Python: a model, a token limit, a tool list and a user message. The example below asks `claude-opus-5-6` to save a cat picture, using the Anthropic Python SDK and the Messages API with no beta header:

```python
client = anthropic.Anthropic()
response = client.messages.create(
    model="claude-opus-5-6",
    max_tokens=1024,
    messages=[{"role": "user", "content": "Save a picture of a cat to my desktop."}],
    tools=[{"type": "computer_toolset_20260801"}],
)
```

What makes this a computer use call is the lone `tools` entry, the toolset `computer_toolset_20260801`.